Steps 3, 4 and 5 of an eval-driven cost-reduction search for a Claude app follow the model × effort walk, the stage that tests pairings of model tier and effort level (each pairing is a "cell"). Their order is fixed. Step 3 hillclimbs the prompt, improving it round by round against the eval, on the frozen model. Step 4 re-probes one cheaper cell under the new prompt. Step 5 is a registered joint confirm of model, prompt and effort together. Running a step later than its position corrupts or wastes the steps in between.